`idmp-analysis` is the analysis skill in the TDengine IDMP Plugin, a listing in the Claude plugin marketplace. It is for listing, searching, reading, and resuming analyses, and for preparing analysis create flows, meaning the flows that create an analysis. The skill's description names four checks: path, trigger type, sub-template, and output attribute.